An in-house HTTP wrapper at a freight-elevator manufacturer adds one credential header to every outgoing call. A developer extending it for a parts-manual search tool needs to know what Claude in Microsoft Foundry accepts, and whether the answer depends on the model.

Two methods are supported, and both use endpoints of the form `https://{resource}.services.ai.azure.com/anthropic/v1/*`, where `{resource}` is the Foundry resource name.

- **API key:** send it in either the `api-key` or the `x-api-key` header, or give it to an Anthropic SDK.
- **Microsoft Entra ID token:** enable Entra ID authentication for the resource, obtain an access token, and send `Authorization: Bearer {TOKEN}`.

The model does matter in one case. For Claude Mythos models, use Entra ID tokens, so a wrapper that only knows how to attach keys needs token support before calling them.